**Q: As I understand it, the ads skill in WhatsApp Business Skills only writes ad copy. Correct?**

No, its scope is wider than copy. The skill is `whatsapp-click-to-whatsapp-ads`, part of the WhatsApp Business Skills plugin that Automations.app lists in the Claude marketplace. The listing says that it both plans and audits Click-to-WhatsApp ads, so it applies to reviewing ads as well as preparing them. Ad copy is one item that it handles. The listing also names conversation starters and attribution, which it describes as running "from spend to qualified chats," meaning the link between the money spent on ads and the qualified chats that result.